**Worked Example: Reading a Get Environment Response**

A developer calls the Claude API's beta endpoint `GET /v1/environments/{environment_id}` and receives this 200 body, which is Anthropic's example response:

```json
{
  "id": "env_011CZkZ9X2dpNyB7HsEFoRfW",
  "archived_at": null,
  "config": {
    "networking": {
      "allow_mcp_servers": false,
      "allow_package_managers": true,
      "allowed_hosts": ["api.example.com"],
      "type": "limited"
    },
    "packages": {
      "apt": [], "cargo": [], "gem": [], "go": [], "npm": [],
      "pip": ["pandas", "numpy"],
      "type": "packages"
    },
    "type": "cloud"
  },
  "created_at": "2026-03-15T10:00:00Z",
  "description": "Python environment with data-analysis packages.",
  "metadata": {},
  "name": "python-data-analysis",
  "type": "environment",
  "updated_at": "2026-03-15T10:00:00Z",
  "scope": "organization"
}
```

**Which environment is it?** The `id` starts with `env_`, the `name` is `python-data-analysis`, and `description` summarizes it in a sentence. The top-level `type` is `"environment"` and `scope` is `"organization"`. The remaining outer fields are `archived_at` (null here), `created_at`, `updated_at`, `metadata` (empty here) and `config`.

**Is it a cloud environment?** Yes. `config.type` is `"cloud"`, and it sits next to a `networking` object and a `packages` object.

**What are its network settings?** `config.networking.type` is `"limited"`. The flag `allow_mcp_servers` is false while `allow_package_managers` is true, and the `allowed_hosts` array holds a single entry, `"api.example.com"`.

**Which packages are listed?** `config.packages` has the type `"packages"` and one array per package manager, six in all: `apt`, `cargo`, `gem`, `go`, `npm` and `pip`. Five of the arrays are empty. Only `pip` has entries, `pandas` and `numpy`.

The word `type` occurs four times in this body, once at the top and once each in `config`, `config.networking` and `config.packages`, so always read it with its full path.